For the fourth time this morning, Diego, a QA tester, watches Claude Code hold off starting with the words `couldn't verify your sign-in with Anthropic yet`. Earlier it said `still loading` and sorted itself out, but this one keeps returning.

Both causes belong to Claude Code's message about organization settings that have to load before a session can start. The first step for either is to let the `Claude Code can't start this session yet` dialog retry, or to run the command again. That was enough for `still loading`. When the sign-in message keeps coming back, as it does for Diego, he signs in again from his shell:

```bash
claude auth login
```

He then starts Claude Code again so that it can load the organization's settings.